**AWS SigV4 with a vault environment-variable credential?**

*Experienced with Claude Managed Agents, first time trying signed requests. Can a client in the sandbox sign with a secret I keep in a vault?*

No, request signing does not work with an `environment_variable` vault credential. A scheme such as AWS SigV4 computes a signature from the secret, and that computation runs in the client, inside the sandbox. The sandbox holds only an opaque placeholder, so the client signs with the placeholder and the service rejects the request. Substitution of the real value happens at egress, after the signature has been computed.

When vault credentials don't fit, register a custom tool. The agent emits an allowed `agent.custom_tool_use` event, your application makes the call with the credential it holds, and it returns a `user.custom_tool_result` event.